**Q: When Claude Code uses a subagent, does its work come out of the same memory as my main conversation?**

No. Subagents in Claude Code run in parallel with your main agent, but they have a completely separate context window. The context window is the finite amount of space Claude can hold in working memory, and file reads, tool calls and tool call results all add to it.

The separation is what makes subagents a way to save context. For a task where you only need the answer, the subagent does the work in its separate window and returns just a summary to the main agent, which keeps your primary context clean.